Bundling and sharing customizations for Claude Code gained a standard method on October 9, 2025, according to Anthropic. The company also said the format was not fixed: it would keep evolving as Anthropic added more extension points, the mechanisms such as slash commands and hooks that let users customize Claude Code. The format that Anthropic committed to as its standard going forward was the plugin.